Creating, updating, listing and fetching Calendly Event Types from Claude correspond to four tool names. Creation is `event_types-create_event_type` and editing is `event_types-update_event_type`. The list action is `event_types-list_event_types`, with a plural ending, while the get action is `event_types-get_event_type`, in the singular. All four appear under Tools on the Calendly plugin's page in the Claude marketplace.